Word (By Anthropic) is an extension listed in the Claude plugin marketplace. It lets Claude interact with Microsoft Word on macOS, and its listing sums up the job as "Control Microsoft Word with AppleScript automation." With the extension added, Claude can create Word documents, edit them, format them and manage them. The platform named for the extension is macOS, since it works through Apple's AppleScript automation.